Forty turns into a stargazing planner's chat, a user asks for a tricky eclipse calculation, and the app wants extra reasoning on that message alone. Doing so may mean sending a request header that earlier calls lacked, and the developer worries this will throw away the saved history.

A first per-message effort change on the Claude Messages API may indeed send a beta header for the first time mid-conversation. Anthropic checked the effect on prompt caching on October 21, 2026. It used 5,000-token conversations on Claude Fable 5.1, Claude Opus 5.5, Claude Sonnet 5.5, and Claude Haiku 5.5, and 100,000-token conversations on all but Claude Fable 5.1, all with one-word replies. The request with the new header read everything the previous request had cached, 54 times out of 54. A system message without a beta header did likewise, 15 out of 15.

The planner can add the header when it is first needed.